An infrastructure reviewer is checking a Linux sandbox setup. The project contains a symbolic link into a location that the running account cannot look at, because a directory above the target is not searchable. He needs to know whether a wildcard read block covers what lies behind that link.

Anthropic Sandbox Runtime (srt) does not follow such a link when it expands a `denyRead` glob, and the result depends on the link's role in the pattern. When the pattern would continue through the link to match something deeper, nothing is denied for it and what lies behind it is not masked. When the link is itself a match, it is still denied, under its own spelling.

With `"denyRead": ["**/build/**"]`, for example, a `build/` directory behind a link of this kind named `vendor` is not masked, because the pattern only passes through `vendor`. He records that gap in his review.